A read-only repository that can't be checked out usually doesn't end a session in a Claude Code self-hosted environment (public beta for Team and Enterprise plans). When the `checkout` lifecycle hook fails for such a repository, for instance one added to a session already running, the runner moves on to the others and attempts to clear what the hook left at the checkout path. The exception is a session left with zero repositories, which the runner still fails. The omitted repository shows up in the session as a `Skipped` step.